**Finding out later that an attestation was cleared**

Someone reviewing past actions on the claude.ai Security posture page can find a record that an attestation was cleared. That record will not reveal whether a comment was lost along with it, even though a clear permanently removes whatever comment the attestation held. An entry for a clear therefore cannot settle whether a comment was deleted. The place where this entry appears is the Activity Feed.